`mount_path="/data.csv"`, written as the `"mount_path"` key of a `resources` entry, sets where an uploaded CSV is mounted in a Claude Managed Agents (beta) session. The entry also carries `"type": "file"` and the `file_id` returned by `client.beta.files.upload`, which receives the local file opened in `"rb"` mode. The mount is part of the Python `client.beta.sessions.create` call.

```python
with open("data.csv", "rb") as f:
    file = client.beta.files.upload(file=f)

session = client.beta.sessions.create(
    agent=agent.id,
    environment_id=environment.id,
    async_tools={"type": "enabled"},
    resources=[{"type": "file", "file_id": file.id, "mount_path": "/data.csv"}],
)
```